A greenhouse controller runs on firmware written in a language with no official Anthropic SDK. Its developer wants Claude to ask for outdoor conditions before advising on vents, and can only send plain HTTP.

Plain HTTP is enough, because tool use on the Claude API works without an SDK. Tool use means describing functions that Claude may ask your code to run. The request is a POST to `https://api.anthropic.com/v1/messages` with three headers: `Content-Type`, `x-api-key` and `anthropic-version`. The tool descriptions go in a `tools` array at the top level of the body, beside `model`, `max_tokens` and `messages`.

```bash
curl https://api.anthropic.com/v1/messages \
  -H "Content-Type: application/json" \
  -H "x-api-key: $ANTHROPIC_API_KEY" \
  -H "anthropic-version: 2026-10-21" \
  -d '{
    "model": "claude-opus-5-6",
    "max_tokens": 16000,
    "tools": [{
      "name": "get_weather",
      "description": "Get current weather for a location",
      "input_schema": {
        "type": "object",
        "properties": {
          "location": {"type": "string", "description": "City name"}
        },
        "required": ["location"]
      }
    }],
    "messages": [{"role": "user", "content": "Should I open the vents in Lyon today?"}]
  }'
```